Testing an idea "in a day instead of weeks or months" was the benefit Niklas Gustavsson saw in senior executives building their own prototypes. Several had produced good ones for ideas long in the back of their heads, which their engineering teams could have built but were focused on other things. Boris Cherny had asked in Office Hours whether engineers, designers or product managers were producing prototypes. Gustavsson replied that it was everyone at Spotify, up to the co-CEOs, whose prototypes were then in the internal app store where employees share prototypes.